# Design Note: Where MCP Configuration Lives in Claude Managed Agents

Connecting a Claude Managed Agents agent to an MCP (Model Context Protocol) server, an external source of tools, is split across three places in the Python SDK's beta API. Two belong to the agent, which is created once and reused by ID. The third belongs to each session.

| Concern | Where it goes | Call |
|---|---|---|
| Which server exists | `mcp_servers` | `client.beta.agents.create` |
| Giving the agent its tools | `mcp_toolset` entry in `tools` | `client.beta.agents.create` |
| Credentials | a vault, via `vault_ids` | `client.beta.sessions.create` |

The declaration names the server and gives its address, with `type` set to `"url"`. It carries no authentication. The toolset entry points back at the declaration: its `mcp_server_name` must be the same string as the declared `name`. The entry may share the `tools` list with the `agent_toolset_20260401` toolset.

```python
agent = client.beta.agents.create(
    name="MCP Agent",
    model="claude-opus-5-6",
    mcp_servers=[
        {"type": "url", "name": "my-tools", "url": "https://my-mcp-server.example.com/sse"},
    ],
    tools=[{"type": "mcp_toolset", "mcp_server_name": "my-tools"}],
)

session = client.beta.sessions.create(
    agent=agent.id,
    environment_id=environment.id,
    async_tools={"type": "enabled"},
    vault_ids=[vault.id],
)
```

A vault is the object that holds credentials for MCP server URLs; `vault` above is one created beforehand, as is `environment`. Since `vault_ids` is a list, a session can attach one vault or several. The agent definition stays free of secrets, and the credentials enter the picture when a session starts and names its vaults.